**Pull request description: scaffold for Claude's text editor tool (Python SDK)**

*Summary.* This change adds the dispatch layer for the Claude API text editor tool, type `text_editor_20250728`, which is the type for Claude 4 and later models. Claude asks for file operations in `tool_use` blocks, and our code has to perform them.

*The dispatcher.* It reads the command and the path, then branches. The branches are empty for now.

```python
def handle_editor_tool(tool_call):
    input_params = tool_call.input
    command = input_params.get("command", "")
    file_path = input_params.get("path", "")

    match command:
        case "view":
            pass
        case "str_replace":
            pass
        case "create":
            pass
        case "insert":
            pass
```

*The caller.* For a `response` returned by `client.messages.create`, this loop builds the `tool_result` block that reports an outcome to Claude:

```python
for content in response.content:
    if content.type == "tool_use":
        result = handle_editor_tool(content)
        tool_result = {
            "type": "tool_result",
            "tool_use_id": content.id,
            "content": result,
        }
```

Reviewers should note that the handler receives the entire block, which is why it reads `tool_call.input` itself. The block's `id` is copied into `tool_use_id`.

*Not included yet.* File access is our job, so the next change adds helper functions for reading, writing and modifying files. We are considering backup functionality in those helpers as a way to recover from mistakes.

*Required before use on real files.* The security step is still open: path validation that prevents directory traversal, backups ahead of any change, graceful handling of errors, and permissions checks.